Turn-scoped messages that have been cleared still belong in the history that a client replays to the Claude API. Kept at their original position and sent verbatim, they do not break preserved thinking's prefix check, which tests that the conversation before a replayed thinking block is unchanged. Mid-conversation `role: "system"` messages follow the same rule: they are safe when left in place and repeated exactly as first sent.